AD FS has to accept the Windows sign-in before Claude Desktop (20.10192.0 or later) can use **Auto-connect** to sign a user in to a managed MCP server with their Windows account. The server-side step adds `"Windows NT 10.0"` to the existing `WIASupportedUserAgents` value. One side effect to expect is that other Windows 10 and Windows 11 browsers also gain sign-in with the Windows account. On the AD FS server, run `Set-AdfsProperties` in PowerShell:

```powershell
Set-AdfsProperties -WIASupportedUserAgents ((Get-AdfsProperties).WIASupportedUserAgents + "Windows NT 10.0")
```